`Apply these changes? (y)es / (n)o / (d)etails` is the prompt at which `ant apply` (`ant` CLI 1.30.0 or later) pauses in an interactive terminal. Above it is the plan, which names the credentials, host, organization, and workspace that will be used and marks each file as a create or an update. Typing `d` expands the plan: a new Claude API resource is shown with its fields, and an update is shown as a field-by-field diff.

```text
± Name                    Plan
+ ./agents/summarizer.md  create

Resources  + 1 to create

Apply these changes? (y)es / (n)o / (d)etails
```